The `git` source type in Claude Code's `extraKnownMarketplaces` setting takes a full repository URL, which is what a plugin marketplace on GitHub Enterprise Server (GHES) needs. In managed settings, the marketplace name is the key, and its `source` object holds `"source": "git"` and the `url`. This entry pre-registers a marketplace called `internal-tools`:

```json
{
  "extraKnownMarketplaces": {
    "internal-tools": {
      "source": {
        "source": "git",
        "url": "https://github.example.com/platform/claude-plugins.git"
      }
    }
  }
}
```

Team and Enterprise plans include GHES support.